# Decision guide: CLAUDE.md, systemPrompt, skill or hook in the Claude Agent SDK

Several mechanisms shape what a Claude Agent SDK agent knows and does. These questions separate them.

**Should the agent have this information in every session?** Put it in `CLAUDE.md` or in a file under `.claude/rules/*.md`. Build commands, coding conventions and architecture decisions belong here. The files enter context at session start when `settingSources` (`setting_sources` in Python) includes `"project"`, so your prompts can leave those conventions out.

**Do people also work on this project in interactive Claude Code sessions?** If they do and they need the same context, `CLAUDE.md` is the right home, since both the interactive sessions and your SDK agents can share it. When no such sharing is wanted, the `systemPrompt` option injects context directly and needs no CLAUDE.md file.

**Is the material only sometimes relevant?** Write a skill, a markdown file that supplies specialized knowledge or an invocable workflow. A code review checklist is an example. `CLAUDE.md` loads in every session, whereas a skill contributes just its description at startup, and its full content loads when it becomes relevant.

**Do you need a command or function to run, such as a check before each Bash call?** Use a hook. There are two kinds, and one agent can have both running side by side:

- A filesystem hook is a shell command defined in `settings.json`. It loads when `settingSources` includes the relevant source, and it is the same hook you would configure for interactive Claude Code.
- A programmatic hook is a callback function handed to `query()`. It executes inside your application process and can return a structured decision.